Writing into a Roam graph with Claude covers several actions: creating or editing a page, a block or an entry in a daily note, leaving a comment, and reorganizing blocks. Claude can additionally append or capture information to graphs that are encrypted. These write abilities come from the Roam Research connector, which is offered in the Claude marketplace on claude.com.